**Decision guide: does the AI Video Enhancer Studio plugin fit the job?**

Four questions help to check a video task against the Claude marketplace listing for the AI Video Enhancer Studio plugin.

1. **Is the computer a Windows PC?** The listing places AI Video Enhancer Studio "on your Windows PC" and names no other operating system.

2. **Does it have an NVIDIA RTX GPU?** The graphics processing unit (GPU) named for the work is an NVIDIA RTX model. No other kind of graphics hardware is mentioned.

3. **Is the task one of the listed operations?** There are four: frame-rate conversion (changing the frames per second), denoising (removing visual noise), stabilizing (steadying shaky footage) and upscaling (increasing resolution). A shaky handheld clip points to stabilizing, a grainy one to denoising, and a low-resolution one to upscaling.

4. **Should an AI agent drive the work?** The purpose of the plugin is to make the AI Video Enhancer Studio software usable from the user's AI agent.

A yes to all four matches what the plugin is described as doing. Someone with a noisy, low-resolution video and a Windows PC with an RTX GPU, for example, has a task that falls under two of the listed operations, denoising and upscaling. According to the listing, that work runs locally, meaning on the user's own PC and on the user's own files.